MCP prompts are predefined workflows in the Model Context Protocol, and they fit any workflow that users should be able to trigger on demand. Good uses include predefined conversation starters, common task templates and specialized workflows optimized for specific use cases. The user chooses when a prompt runs, through a UI action such as a button click or a slash command.